Claude Mythos 5.1 was released on September 1, 2026. Its lifecycle status is Active (verification required), reflecting that only organizations verified through Anthropic's verification programs can use it. Retirement will come no sooner than September 1, 2027. That date is the earliest possible retirement, one year after release, and is not a scheduled shutdown date.